Pass rates came out identical when a developer tested a chess-lesson generator on the Claude API with and without its mandatory reasoning preamble. He drafts a note saying the preamble "has been proven to do nothing".

That wording overreaches, as a comparable measured ablation shows. In it, prompts with and without a forced-reasoning ritual landed within 2% on cost and tied exactly on the held quality gate, the quality bar fixed for the search. The partial-credit diagnostic, a secondary score, moved all the same. The ritual was judged dead weight only at the scale the test could detect.

"Tied" is relative to a metric. An accurate note for the chess app names the metric on which the versions tied, gives the cost gap, reports any movement in partial-credit scores, and limits the verdict to effects large enough for this test to see.